**WAG at a glance: status, platform, header**

WAG, the abbreviation for workload authorization grants, is the part of agent identity in Claude Managed Agents that lets an agent reach an OAuth-protected MCP server under its own identity. It is offered on the Claude API in beta, for organizations that have requested access, and the beta status is the same for all models. Requests must carry the Managed Agents beta header:

```
anthropic-beta: managed-agents-2026-04-01
```